A Slack member who has connected a Claude account can have Claude work with their personal connectors, on their own claude.ai account, with the results attributed to them rather than to Claude's channel service accounts. Any pull request opened this way still shows the Claude GitHub App as its author. In Claude Tag, this is the behavior of a one-to-one DM with `@Claude`.